An editor at a trade magazine, Fatima, uses an in-house tool built on the Claude API to draft background notes from online material. For every claim she wants to see the passage it rests on and where that passage lives, and she currently hunts for each one by hand.

Claude's built-in web search tool returns citations that answer this. A citation block is text that supports one of Claude's statements. Citations include the specific text Claude used to support its answer, along with the source URLs, so it is clear which information came from which source. Fatima asks her developer to display the citation blocks from the response inline with Claude's text, and she can then compare each quoted passage with the claim. The magazine's organization needs the Web Search tool enabled at https://platform.claude.com/settings/capabilities.